An analyst asks a Claude API application to summarize survey numbers, save the summary as a file, and keep adjusting the calculation until it comes out right. That one request combines analyzing data, generating a file, and iterating on a solution. All three get done by running Python or Bash code in a sandboxed container, and the Claude Platform feature built for that work is the code execution tool.